The tool runners shipped in Anthropic's C#, Go, Java and PHP SDKs have no client-side `compaction_control`, the parameter that makes an SDK replace a long Claude API history with a summary. These four SDKs rely on server-side compaction at a token threshold. It is compatible with their tool runners and is enabled by placing the `compact_20260112` edit in the request's `context_management` parameter.